**Q: How do I turn on server logs under MCP 2026-07-28? I used to call `logging/setLevel` once and was done.**

Set the level on each request instead. Model Context Protocol (MCP) specification revision 2026-07-28 removed `logging/setLevel`, together with `ping` and `notifications/roots/list_changed` (SEP-2575). The log level now goes in a request's `_meta` field under the key `io.modelcontextprotocol/logLevel`, and it is set per request. Leaving it out means silence for that request, because servers MUST NOT emit `notifications/message` for any request that did not include the field. When they are sent, those `notifications/message` notifications arrive on the response stream of the request they relate to. While you're migrating, take out any code that sends `ping` or `notifications/roots/list_changed` as well.